**A reminder template that reads live values**

A function that fills "N tasks left" from a counter is safe for producing a new reminder. It is unsafe for regenerating old ones: a copy sent as "5 tasks left" would go back as "3 tasks left". On Claude API models such as Claude Fable 5.2, thinking blocks are verified against the messages that preceded them, so regenerating, rephrasing or dropping a sent reminder voids later reasoning. Store what went out and resend it, covering each mid-conversation `role: "system"` message and sub-agent histories too. The check being satisfied is preserved thinking.